**Q: Getting "The parameter is incorrect" on Claude Desktop after deploying through MDM on Windows. Bad package?**

Usually the cause is two updaters. Claude Desktop for Windows has an in-app updater, and when both it and your MDM (mobile device management tool) register the package, duplicate entries are left under the Claude package family. That is what this error typically signals.

The fix is to choose a single update owner. To give the job to the MDM, set the `disableAutoUpdates` policy to 1 and push new MSIX builds yourself. To give it to Claude Desktop, leave `disableAutoUpdates` unset, deploy once with a Win32-wrapped `Add-AppxProvisionedPackage` install, and use a detection script that checks `Get-AppxPackage -Name Claude` for a version at or above the provisioned one.